Claude Cowork is available on five plans: Pro, Max, Ultra, Team, and Enterprise. How it appears depends on the message box. Some users see separate Chat and Cowork options, which is the legacy interface. When the message box has no such separate options, chat and Cowork are combined, and Cowork's cross-device behavior, such as starting on one device and continuing on another, applies to every conversation.